An architecture student wants feedback from Claude in a single chat. She has 25 files, including a site rendering of 9000x9000 pixels and a 600-page PDF of building standards that weighs 120MB.

Chat uploads in Claude have four limits:

- 500MB per file
- up to 20 files per chat
- image dimensions up to 8000x8000 pixels
- PDFs up to 1000 pages

Her PDF is within both the size and page limits, although at over 100 pages Claude processes only its text. The rendering must be scaled down to 8000x8000 pixels or less, and she needs to cut the set to 20 files or move the rest to another chat. Depending on how long the extracted content is, additional token limits may also apply.